A Claude Desktop MCP server with a space in its name won't make it into Claude Code through the import, which runs on macOS and Windows Subsystem for Linux. One bad name doesn't stop the whole operation: the rejected name is reported and the other chosen servers still come across. The cause is a naming restriction that Claude Desktop doesn't enforce but that applies to every server added through Claude Code's `claude mcp` commands, which allow nothing beyond letters, numbers, hyphens, and underscores. The command that applies it during import is:

```bash
claude mcp add-from-claude-desktop
```